**Big database, Helm timed out upgrading self-hosted Claude Managed Agents, migration log looks clean. Retry now?**

Not yet. The Job that runs the database migration continues after Helm times out, and a new `helm upgrade` attempt restarts any index build that hasn't finished.

You've read the logs, so check the Job's status next, in the terminal where `$server` holds your server Deployment's name:

```bash
kubectl -n cma-server get job $server-migrate
```

A log with no problem in it can simply mean that a large database needs more time. Let the Job finish, and then run `helm upgrade` again. The same check applies when `helm upgrade` hangs rather than timing out.